**Q: I always assumed the counts on a Claude Code Review check run covered only the latest review. But after a tiny push, they seem to include an old finding. Bug?**

That is expected. The severity counts, the JSON on the first line of the `Claude Code Review` check run's Details text, include findings from earlier reviews of the pull request whose threads are still open.

The exception is a check run that kept an earlier result, which happens when Code Review reuses a previous review after a push instead of starting a new one. Under the title `Code review skipped — no new changes`, the counts leave out nits and pre-existing findings from earlier reviews that are still open. With that title, no Important finding (a bug to fix before merging) from the earlier review is still open.